**Q: I've just been made owner of a live agent. What am I on the hook for?**

Anthropic's forward deployed engineering playbook gives owners of a live agent two key responsibilities: measuring the agent, and keeping the agent and the SOP (standard operating procedure) in step.

Measuring has several parts. Run sampled QA on live output. Run regression evals on every change, including model upgrades. Set alerts on drift and on cost per case. When reviewers find a case the agent got wrong, add it to the golden dataset, the set of real cases with the inputs the agent sees and the outputs the work should produce, so the next change is tested against it.